**The written report in the Claude Security plugin**

The Claude Security plugin for Claude Code lives at plugins/claude-security in the GitHub repository anthropics/claude-plugins-official. It puts a team of agents to work as security researchers on a codebase, and a scan ends with a file named CLAUDE-SECURITY-RESULTS.md. The rules for that file are in `report-spec.md`, which is addressed to the Security Lead, the agent that assembles the report from the workflow's findings. Writing the report is the delivery step of the scan job, and the spec is meant to be loaded only when a scan reaches delivery.

Among a scan's outputs, the markdown report is the one artifact written as prose rather than generated. The spec names its reader precisely: an engineer who owns the code, is busy, and will decide in about ninety seconds whether to act on each finding.

The machine-readable companions come from a script. `render_report.py` builds the JSONL, the SARIF and the stamp out of `findings.json` and `votes.json`. The Security Lead is told not to write any of those three by hand and not to restate the JSONL inside the markdown, since the markdown is the part a person reads.

The report's layout is fixed:

```markdown
# Claude Security results

## Coverage

## Findings

## What was verified
```

Directly under the top heading sits a single paragraph. It states what was scanned (path, revision, mode and scope), when the scan ran, at what effort, and the headline result, which is either how many findings there were at what severities or that there were none.